Footnotes holding sources and notes are the smallest text on a banking pitch slide, typically 8-9pt italic. Table cells come next at 9-11pt regular, under column headers of 10-12pt bold, while bullets and body text (called block content) run 11-14pt regular. A template's own specifications can call for adjusting any of these ranges. The figures belong to the pitch-deck skill of the Pitch Agent plugin, which Anthropic keeps in its financial-services repository.